**Giving a custom helper its instructions and know-how up front**

Andre builds internal dashboards and keeps a skill, a reusable set of prompts, describing his charting conventions. His custom Claude Code helper never follows them, even after he invokes the skill in the main chat.

A subagent that isn't a fork doesn't see skills already invoked in the main conversation. Its system prompt is the agent's own prompt plus environment details that Claude Code appends, and a custom subagent defines that prompt in its markdown body or its `prompt` field. Skills reach it through the `skills` field: the full content of any skill named there is preloaded into the subagent's initial context. Andre names his charting skill in that field of his custom subagent. The built-in agents don't preload skills, so this approach needs a subagent he defines himself.